**Am I right that Anthropic's knowledge work plugins are meant as a base to customize, not a finished fit for my company?**

Yes. Each plugin in the anthropics/knowledge-work-plugins repository bundles the skills, connectors, slash commands and sub-agents for a specific job function. Anthropic says that out of the box they give Claude a strong starting point for helping anyone in that role. It also says the real power comes when you customize them with your company's own tools, terminology and processes, so that Claude works like it was built for your team. In practice that can mean editing `.mcp.json` to point at your tool stack, or adding your terminology and processes to the skill files.